Parallel tool calls on the Claude API are several `tool_use` blocks arriving within one assistant turn. Claude Sonnet 5.5 may do this: in a Claude Cookbook run, its thinking noted that London weather and tech news were unrelated requests and could be fetched at once. A tool-use loop must therefore execute every `tool_use` block, not just the first. The Anthropic Python SDK code gathers them with a list comprehension:

```python
tool_use_blocks = [block for block in response.content if block.type == "tool_use"]
```